**Q: Since Binder Gauntlet documents a cluster route, I assume it has been proven on customers' Kubernetes or Slurm clusters. Is that right?**

No. The cluster README for Binder Gauntlet, Anthropic's plugin for designing de novo miniprotein binders, gives the status of its cluster route (Route B) as "written down, not yet run on a customer's cluster." The tested part is the design loop itself, which the README says has been run many times on single data-centre GPUs, the setup the guide calls Route A. The untested part is pushing each step through a cluster scheduler from a Claude Code session. For that reason the README tells users to expect to adjust three things for their own site: node selection, storage and the container image.